The `between_tools` thinking type tells Claude Sonnet 5.5 to skip up-front thinking, and no thinking setting on this model is lower. On the Claude API it is sent like this:

```json
{"thinking": {"type": "between_tools"}}
```

Integrations that currently have thinking off should move to it. The setting depends on effort, the main control over how much the model thinks: `low`, `medium` and `high` accept it, while pairing it with `xhigh` or `max` produces a 400 error.